Enforcing a web tool restriction across all users of Claude Desktop on third-party (3P) is a job for the administrator's configuration, specifically listing `WebSearch` or `WebFetch` in `disabledBuiltinTools`. Asking people to adjust their personal settings doesn't achieve it, since each person can reverse the choice whenever they like. Even a user's **Blocked** value has a narrow scope: it takes away the single tool, while browser tools and shell commands continue to reach the hosts that the configuration permits.